An engineering manager wants AI to take on coding tasks, but she needs a clear rule for which tool does what and which checks come before release. Mid-Ohio Food Collective's workflow for its FreshTrak platform, described in Anthropic's case study, is one example. Engineers brief Claude Tag in Slack. It works through the FreshTrak codebase, opens a pull request, and takes the team through rounds of review before anything reaches the CI/CD pipeline, the automated path that builds and releases code. Claude Code is where engineers do deeper work: larger refactors, migrations and multi-service changes. Nothing merges unless three conditions are met: a human engineer approves it, automated tests pass, and the pull request has had at least one round of Claude-assisted code review.